**Agent versions in Claude Managed Agents**

In Claude Managed Agents, an agent is a saved definition that holds a model, a system prompt and tools, and sessions run against it. Agent definitions are versioned. Each call to `client.beta.agents.update(...)` in the Anthropic Python SDK produces a new version of the agent, and the object that the call returns reports that new version in its `version` attribute. These methods sit under the SDK's `client.beta` namespace.

A change of system prompt looks like this, where `agent` is the object obtained earlier from creating or retrieving the agent:

```python
updated = client.beta.agents.update(
    agent.id,
    version=agent.version,
    system="You navigate GitHub repositories. Be terse.",
)
print(f"updated to version {updated.version}")
```

The agent ID is the positional argument, while `version` and `system` are keyword arguments. The `version` value is the agent's current version, not the one to be created. Supplying it confirms that the edit starts from a known state. If another process has updated the same agent in the meantime, Managed Agents rejects this update instead of silently overwriting the other change.

Older versions do not disappear when a new one is produced. Every historical version remains queryable through the `versions` sub-resource:

```python
versions = client.beta.agents.versions.list(agent_id=agent.id)
print(f"agent has {len(versions.data)} versions")
```

Here the ID travels as the keyword `agent_id`, unlike in `update`, and the versions arrive in the response's `.data`.